Claude Academy, at academy.claude.com/courses, is a catalog of courses on three subjects: working with AI, building with Claude, and the Model Context Protocol (MCP). The catalog sorts its courses into five groups, titled "Start your journey", "Learn the products", "Become AI fluent", "AI Fluency, for your world" and "Build with the API". Every listing gives the number of lessons, and most also state a quiz count.